**Admin checklist: preparing Claude's Microsoft 365 write tools for December 9, 2026**

This checklist is for Team and Enterprise organizations that added the Microsoft 365 connector before November 9, 2026. Organizations that have enabled HIPAA aren't part of these changes to default blocks and limits.

☐ **List the tools blocked by default.** If you used the connector before write tools or the Teams write tools launched, some are blocked until at least December 9, 2026. Always allow or Needs approval switches one on immediately; a default restriction of No restriction leaves it off.

☐ **Block what should stay off.** On or after December 9, 2026, a tool still blocked by default and left unchanged is turned on and set to Needs approval. Setting it to Blocked keeps it off, and tools on a connector that is wholly Blocked stay blocked.

☐ **Act on the notice, if one appears.** It concerns the 11 limited tools that send email or Teams messages, manage calendar events, or set automatic replies. You can set them to Always allow from Review write tools, Review tool restrictions, or the Tools tab. Repeat the save on each Microsoft 365 connector you have, and redo any Always allow saved before November 9, 2026.

☐ **Expect old choices to return.** When the limit ends for a tool you set to Always allow, members who picked Always allow for it in the past can stop being asked right away. Claude asks other members by default until they choose it, except in "Automatically approve" mode.

☐ **Review scheduled tasks.** A tool on Always allow may run with nobody asked, in "Automatically approve" mode and in some scheduled tasks, such as a cloud scheduled task set to "Automatically approve" or a Claude Code routine. Tools on Needs approval can become unavailable to scheduled tasks.